To fix links that open in the wrong context in an Android virtual-agent app, a developer needs an explicit distinction between the `_self` path and the `_blank` path. Multi-window behavior should also be implemented together with `shouldOverrideUrlLoading`. This is the recommendation of the partner-built Zoom plugin in Anthropic's knowledge-work-plugins repository, whose virtual-agent skill gives it on the Android troubleshooting page under the heading "Link Opens in Wrong Context".